**An allowed host that Claude still can't reach**

Sometimes a host is permitted in the configuration of Claude Desktop on third-party (3P), yet Web Fetch still fails to reach it. One cause is the corporate network: if the perimeter firewall blocks a host, that host stays unreachable regardless of the app's settings. The firewall is an outer layer that works independently of the app's own egress allowlist, the key named `allowedEgressHosts`.